A language-practice app holds long conversations on Claude Haiku 4.5 and stores every response whole, reasoning included. Its developer is forecasting costs and assumes that resending the reasoning from twenty past exchanges adds to each new bill.

For this model, that assumption overstates the cost. On the Claude API, Claude Haiku 4.5 keeps only the thinking blocks (Claude's reasoning) of the turn in progress by default. It strips earlier ones once a user message that isn't a tool result arrives.

Thinking from earlier turns on a model that strips it doesn't count toward `max_tokens`, doesn't use the context window and isn't billed. He can keep sending the blocks back and leave past-turn thinking out of both his cost forecast and his window estimate. Thinking generated for the current request still belongs in the forecast, since it is billed as output.